**Testing is finished on our Keycloak realm for self-hosted Claude Managed Agents. Anything to clean up?**

Delete the test agent's user. That user was given the role of every scope, which means anyone able to start the test agent's sessions has every scope. The deletion applies after any testing, including later reruns.

When you need it again, recreate it the way you add any agent:

1. Add a user with no group.
2. On **Role mapping**, assign the role of every scope.
3. On **Identity provider links**, link the deployment's provider, with the agent ID as **Username** and the grant's `sub` as **User ID**.